The Zoom Mail REST API has four key endpoints besides the one for sending, as listed in the Zoom Mail reference of the partner-built Zoom plugin for Claude. POST `/emails/mailboxes/{email}/messages` creates or adds a message to a mailbox. POST `/emails/mailboxes/{email}/drafts` creates a draft, and POST `/emails/mailboxes/{email}/labels` creates a label. GET `/emails/mailboxes/me/profile` returns the mailbox profile, and that response includes an `email` field.